**Where a platform's own customer reference belongs**

A platform that knows an end customer as `"user_12345"` can record that value when it registers the customer on the Claude API. It goes in `reference_id`, nested alongside `account_status`, `country`, `entity_type` and `onboarded_at`, while `name` and `metadata` stay outside as top-level fields. The enclosing object is `external_user_details` in a Create User Profile request.

```json
{"name": "Example User", "metadata": {}, "external_user_details": {"reference_id": "user_12345"}}
```

Every field in that object is optional. Requests under the legacy `user-profiles-2026-03-24` or `user-profiles-2026-08-18` beta header cannot send it; they use top-level `external_id`, plus `external_user_onboarded_at` under the later header.